**Maintaining an MCP server whose schema the API refused**

Two jobs fall to the maintainer of a Model Context Protocol (MCP) server after the API rejects one of its tool input schemas in Claude Code. One is correcting the schema on the server. The other is validating every argument that arrives, since Claude can still call the tool and its calls might not conform to the schema. The API's own explanation for the rejection is in Claude Code's debug log, at the end of the line naming the tool, after the words `The API said:`.